**Claude Cowork says the task is done, but I can't find the files. Where should I look?**

Check two things. First, confirm that you've granted Claude the appropriate file access permissions. In Claude Cowork, Claude can only read and write files in folders you've connected, so it can't save to a folder that you haven't given it access to.

Second, review the output location that Claude specified when it completed the task. The files may have been saved somewhere other than the place you had in mind, so reopen the session, find the location Claude named, and look there.